**Q: Does Anthropic offer anything that helps me give each Office user their own MCP servers and skills?**

Yes. The claude-for-msft-365-install plugin, in Anthropic's anthropics/financial-services GitHub repository, includes a command for it. `/claude-for-msft-365-install:bootstrap` helps an admin build a bootstrap endpoint, a service the admin hosts that delivers per-user MCP servers, skills and dynamic config to the Claude Office add-in. Install the plugin first:

```bash
claude plugin marketplace add anthropics/financial-services   # if not already added
claude plugin install claude-for-msft-365-install@claude-for-financial-services
```

Then run `/claude-for-msft-365-install:bootstrap` inside the session. The plugin as a whole is admin tooling for configuring the add-in to call your own cloud (Vertex AI, Bedrock or an LLM gateway) instead of Anthropic's API.